Sandbox credentials are what a developer uses to start working with the Airwallex Platform through Claude. The Claude marketplace listing for the relevant connector directs developers to their Airwallex sandbox credentials as the way in. That connector, which supplies Claude with documentation, API references and sandbox testing tools, is the Airwallex Developer MCP (Model Context Protocol) server.